Warehouse pickers start their shift at six and ask a handheld assistant where stock is shelved. Its developer wants the large floor-plan prompt ready a minute earlier and wonders what the priming call should contain, since live questions go to `claude-opus-5-6` with adaptive thinking at high effort.

The Claude API handles this with a cache pre-warm, a `max_tokens: 0` request that writes the prompt cache without generating a reply. For adaptive-thinking traffic, the pre-warm repeats the `thinking` and `effort` values of the live requests. Both are rendered into the prompt, so other values can produce an entry the pickers' requests never hit. In the Python SDK:

```python
client.messages.create(
    model="claude-opus-5-6",
    max_tokens=0,
    thinking={"type": "adaptive"},
    output_config={"effort": "high"},
    system=[{
        "type": "text",
        "text": FLOOR_PLAN_PROMPT,
        "cache_control": {"type": "ephemeral"},
    }],
    messages=[{"role": "user", "content": "warmup"}],
)
```

These values are right only because live traffic sends them. An app with different settings repeats its own.